On Friday evening a podcast archive's tagging job paused at its spending cap. On Monday the developer went to top it up and found that the job had already ended with `timeout_error`. The job was a workflow run in Claude Managed Agents (beta), the execution of a program the agent wrote to run many agents.

Every run has a lifetime: 24 hours by default, or the lifetime that the agent sets. When it passes, the run ends with `timeout_error`. Pausing doesn't stop that clock, so a run can time out while it sits paused. No event reports what lifetime the agent set, so the client can't read the deadline from the stream. For the podcast job, the developer needs to raise or remove the budget soon after the session reports `idle` with `budget_reached`.